**Q: I want each request to run as long as possible before pausing. The field takes up to 60, so what's the real ceiling on the Anthropic-managed Google Cloud offering? 30?**

It's 29. In general `server_timeout_minutes` accepts any integer from 15 to 60, but for Resumable Messages (beta) on Claude Models on Google Cloud (Anthropic managed) the range to use is 15 to 29. A request there can end after 30 minutes with no resumption token, so the server timeout has to come before that point for the turn to pause.

```json
"server_timeout_minutes": 29
```

Set it at the top level of the request and include the `resumption-2026-10-08` beta header. The `server_timeout` stop sometimes arrives earlier than the number you set.